The claude.ai app is the alternative route for tagging a classic project, meaning a project outside the new projects experience. The project tag endpoints, in beta on Claude Platform, depend on having the project's ID. If you can't get a classic project's ID, the tag can be applied in claude.ai instead. The person who does this has to be someone who can edit that project.